The `create` method of `client.messages.batches` in the Claude Ruby SDK accepts an array under `requests:`. Every element is a hash with two keys: `custom_id`, which labels the request, and `params`, which holds `model`, `max_tokens` and `messages`. The call returns a batch object. Store its `id`, because a Message Batch can take up to 24 hours.

```ruby
batch = client.messages.batches.create(
  requests: [{
    custom_id: "request-1",
    params: {
      model: :"claude-opus-5-6",
      max_tokens: 16000,
      messages: [{ role: "user", content: "Summarize climate change impacts" }]
    }
  }]
)
puts "Created #{batch.id}"
```